`--teleport` is the Claude Code flag that moves a session between the cloud and the terminal. Teleport sessions are supported when the repository is hosted on a GitHub Enterprise Server (GHES) instance, a self-managed alternative to github.com. As with the rest of Claude Code's GHES support, this applies to Team and Enterprise plans.